Short messages for state and a long description for rules: that is how Anthropic's orchestration mode example for the Claude API divides its instructions. An orchestration mode makes parallel subagent fan-out the session default. Its reminders are mid-conversation system messages (supported only on some models and platforms) that switch the mode and refer elsewhere for detail. The detail covers when opt-in is needed, the standing consent, how to size the fan-out and which quality patterns to use, and all of it is written in the description of the Workflow tool.